Suppose a Claude Code deployment must send Opus 4.7 to one provider ID and Opus 4.6 to another. The `ANTHROPIC_DEFAULT_*_MODEL` environment variables can't express this, because each one configures a single model ID for a whole family alias such as `opus`. Mapping two or more versions of the same family to distinct provider IDs calls for a per-version table that pairs each Anthropic model ID with the exact string to send to the provider's API. That table is the `modelOverrides` setting.